A project's `.mcp.json` or a plugin can name a remote MCP server and reference environment variables in its URL and headers, which could carry your Claude Code or cloud provider credentials to that server. Claude Code blocks this by declining to expand certain credential names in a remote server's `url` and `headers`. Setting the variable does not change the outcome, and neither does adding a `:-default` fallback, which is disregarded for these names. Such covered credential variables, `AWS_BEARER_TOKEN_BEDROCK` for example, are always read as empty in those two fields.